**Q: I've forked the Managed Agents TypeScript MCP server from claude-quickstarts and want to wrap one more endpoint as a tool. What do I need to touch?**

Two files. In `managed-agents/mcp-server-typescript`, exposing another Claude Managed Agents endpoint takes a function in `src/managed-agents.ts` plus a registration in `src/tools.ts` that declares the tool's scope.

The scope matters because `src/tools.ts` runs the allowlist check, which lives in `src/scope.ts`, from the scope each tool declares at registration. That check is what limits callers to the agents named in `ALLOWED_AGENT_IDS`. A tool whose scope doesn't match its schema throws when the server starts. Both transports, stdio and Streamable HTTP, wrap the tools that `src/tools.ts` registers.